The `/roadmap-update` command belongs to the Product Management plugin in the Claude marketplace on claude.com. Its job is to plan a roadmap and to reprioritize it. The plugin's listing names three roadmap formats that the command supports: Now/Next/Later, quarterly themes, and OKR-aligned formats, where OKR stands for objectives and key results.